# Worked example: Agent Skills discovery inside a sandbox

An agent with Agent Skills support runs in a container and clones a repository at session start. A skill is a directory holding a `SKILL.md` file, and the clone contains three:

```text
<project>/.agents/skills/code-review/SKILL.md
<project>/.<your-client>/skills/code-review/SKILL.md
<project>/.agents/skills/charts/SKILL.md
```

**Finding the skills.** These are project-level skills, so they travelled with the code and the agent scans them from the repo's directory tree despite the sandbox. The agent also has a built-in `pdf-processing` skill, packaged as a static asset in its deployment artifact, which is available in every session with no external fetching.

**Parsing.** For each file, the agent finds the opening `---` at the start and the closing `---` after it, then reads the required `name` and `description` and any optional fields from the YAML in between. The trimmed remainder is the body.

**A collision.** Both `code-review` files declare the same `name` in the same scope. First-found and last-found are equally acceptable if applied consistently. This agent always keeps the first, and it logs a warning that the other skill was shadowed.

**A mismatched name.** The file in `charts/` declares `name: data-analysis`. The specification requires the name to match the parent directory, but lenient validation deliberately relaxes that for compatibility with skills authored for other clients. The agent warns and loads the skill, as it would for a name longer than 64 characters.

**Bodies.** This agent reads each body at activation from `location`, the absolute path to the `SKILL.md` file. That uses less memory in aggregate and picks up file changes between activations. Storing bodies at discovery would have made activation faster.